A new instructional coach at a district has been asked to give staff a shared way to talk about AI. Teachers keep asking scattered questions, some about planning units, others about emails home, and she wants one structure that covers them all.

Claude Academy's course AI Fluency for K-12 Educators offers that structure: the 4D Framework, also called the AI Fluency Framework or simply the 4Ds. It consists of four competencies, namely Delegation, Description, Discernment and Diligence. The course applies each one to the daily work of pk–12 educators and maps the framework onto tasks teachers already do, from lesson planning to parent communication. She can begin with the 7-minute video "Introducing the 4D Framework for AI Fluency" and then use the four terms as the common vocabulary for her staff conversations.